A film festival's programming assistant should open links that staff paste and links from the festival's submissions tool, but nothing found through web results. On the Claude API, the web fetch tool's optional `url_sources` parameter expresses this, with one key per origin. Each key defaults to `{"type": "all"}`.

- `user_input` covers user messages and takes only `"all"` or `"none"`.
- `client_tool_results` covers tools the application runs and takes `"all"`, `"none"`, or an `"only"` or `"except"` filter naming tools.
- `server_tool_results` covers earlier web search and web fetch results and takes those same four values.

The festival needs to change one key, leaving the other two at their defaults:

```json
{
  "type": "web_fetch_20260209",
  "name": "web_fetch",
  "url_sources": { "server_tool_results": { "type": "none" } }
}
```

The parameter works with `web_fetch_20250910`, `web_fetch_20260209`, `web_fetch_20260309`, and `web_fetch_20260318`.